**What's actually in the Claude Fable 5.1 / Mythos 5.1 system card? Prices? Model IDs?**

Look there for two things. The first is the safety evaluations of Claude Fable 5.1 and Claude Mythos 5.1. The second is the deployment decisions made about those two models. You can read both at https://www.anthropic.com/claude-fable-5-1-mythos-5-1-system-card.

The other items you asked about have their own homes on Claude Platform. The full price list is at https://platform.claude.com/docs/en/about-claude/pricing. How model IDs, aliases and pinned snapshots work is described at https://platform.claude.com/docs/en/about-claude/models/model-ids-and-versions. For a quick answer on the ID itself, Claude Mythos 5.1 is `claude-mythos-5-1` on the Claude API, and it is open only to organizations verified through Anthropic's verification programs.